A greeting card generator asks for three candidate verses per call and lets the customer choose. Its OpenAI SDK code sets `n` to 3, and the first trial against Claude fails with a 400 error.

In the OpenAI SDK compatibility layer, which lets OpenAI client code call the Claude API, `n` has to be exactly 1, and every other value produces that error. The app can make three requests to collect three verses.

Much of the remaining request carries over as written. `max_tokens`, `max_completion_tokens`, `stream`, `stream_options` and `parallel_tool_calls` are all fully supported. Any `stop` sequence works as long as it is not whitespace, so a marker such as `END` is a suitable choice for closing a verse. The `model` field takes a Claude model name, for example `claude-opus-5-6`.